A dentist has just connected Indonesian market data to Claude and is staring at an empty message box, unsure how to phrase a request. The marketplace listing for the Invezgo connector gives four example prompts to start from:

- "Who are the biggest shareholders of BBRI?"
- "Show foreign net buy for BBCA this week"
- "Which brokers accumulated TLKM over the last month?"
- "Summarize my portfolio performance"

Each touches a different part of what Invezgo offers: shareholder composition, foreign flow, broker accumulation and the user's own Invezgo account. They are ordinary sentences, and two of them include a time span in everyday words. The dentist can copy one as written or swap in another stock from the Indonesia Stock Exchange, asking in English or Bahasa Indonesia.